An assistant principal supervises the math, science and history departments. One checklist for all three feels wrong to him, since a strong science lesson and a strong history lesson ask different things of students.

The rubrics in Anthropic's k12-teacher-skills repository branch by subject for this reason, under a Pedagogy commitment called discipline-specific instructional models. Math rubrics measure full standards coverage and student discourse. Science rubrics require inquiry, writing and quantitative reasoning. Social studies rubrics focus on sourcing and argumentation.

For lesson plans, the files sit in `k12-lesson-plan-creation/rubrics/`. He applies `shared.csv`, the core criteria for all lessons, first and then layers in the subject file: `math.csv`, `science.csv` or `social_studies.csv`. The subject-specific criteria extend the shared set, so a science lesson is scored against `shared.csv` plus `science.csv`.